**What disabling the node DNS proxy costs on an existing AKS pool**

Switching off the DNS proxy on an AKS pool that already exists reimages its nodes, which interrupts running commands in self-hosted Claude Managed Agents sessions yet leaves `/workspace` files intact. The change is required for the `closed` and `gateway` egress modes in each pool able to host sandboxes or the egress gateway, since a sandbox with a route to the proxy refuses to start. AKS might have enabled it automatically. The proxy is LocalDNS. Set the top-level `mode` in Microsoft's template to `Disabled`, save it as `localdns.json`, and add `--localdns-config ./localdns.json` to `az aks nodepool update`, or to `az aks nodepool add` when creating a pool.